**Q: Our marketplace entry is already pinned to a commit SHA. Why does the scan-plugins pin check still complain about our MCP server?**

The pinned SHA fixes the plugin's files, but not code that a server pulls from a package registry when it launches. The static pin check in the scan-plugins action (anthropics/claude-plugins-community) flags an MCP server whose `command` is a package-manager runner, meaning `npx`, `bunx`, `uvx` or `pipx`, when its package spec is floating. A spec is floating if it is a dist-tag like `@latest`, a version range, or a bare unversioned name that isn't locally vendored. A bare name under a symlinked `node_modules` also counts as floating. Such a server launches registry-resolved code at session start, and the entry's pinned source SHA does not fix what that code is.